All of a museum-cataloguing startup's model calls go through Amazon Bedrock. When an auction house wants to apply to Anthropic for zero data retention (ZDR), the developer hunts through the cloud setup for a way to generate the invitation.

The invitation is an enrollment link, created for a user profile (the record that represents one end customer). A platform on a cloud platform still creates both from an organization on the Claude API. That organization must be set to **Customer use** in the Verification Portal and be without HIPAA readiness; if the startup has none, it asks its account team.

Timing matters as well. The startup contacts its account team before accepting the **Platform Zero Data Retention terms**, because the team might need to set up access first. The same holds for Claude Models on Google Cloud (Google managed) and Microsoft Foundry.